**Q: Fresh machine, first ever launch is a `claude -p` script. It finished without the MCP servers we push from server-managed settings. Interactive use seems fine. Expected?**

Yes. On a machine's first launch, no server-managed settings are cached yet, so Claude Code can start before your `managedMcpServers` entries arrive. What happens next depends on the kind of session. An interactive session that starts early connects the provided servers as soon as the settings arrive. A non-interactive `claude -p` run that has already started can finish without them.

This timing applies when `managedMcpServers` (Claude Code v2.1.259 or later) is delivered through server-managed settings. With gateway sign-in, the policy loads before the session starts, so a first launch doesn't skip the provided servers.